root-cause-capa, a Claude for Manufacturing skill, requires no connector and runs on exports alone. It reads the consolidated dataset along with historian (sensor and process history) and inspection exports from Microsoft 365. Lots, material receipts, supplier and purchase order (PO) come from the ERP, which is Oracle NetSuite or Infor M3. Maintenance history from the CMMS, the plant's maintenance management system, arrives via the data-consolidate skill, and the nonconformance report (NCR) comes from the ncr-writeup skill.